**Why a second project usually needs no new GitHub setup**

Someone creating another project on repositories that Claude can already reach generally has no GitHub work to redo. The account connection is made once, and app access is granted at the level of a repository, or of a whole GitHub organization if all its repositories are included. That access comes from the Claude GitHub App. In Claude Code Projects (public beta for Pro, Max, Ultra, Team, and Enterprise), the setup steps return only for a repository outside the app's current coverage or for one whose organization enforces SSO.